**Same host, so the redirect keeps my key, right?**

*I know HTTP clients strip credentials when they get bounced to a different server. With the Anthropic Ruby SDK my redirect stays on one hostname and only upgrades the scheme, so I figured I'm safe.*

That redirect drops the key. The Anthropic Ruby SDK removes the `Authorization` header whenever it follows a redirect to another origin, and going from `http` to `https` on an unchanged host counts as another origin.

This matters for API keys as of Claude API version `2026-10-21`, because the Ruby SDK now sends `api_key:` or `ANTHROPIC_API_KEY` as `Authorization: Bearer <key>` instead of in `X-Api-Key`. The key travels in the header that gets removed, so the redirected request goes out without it.